# Design note: records and access are separate in Claude for Government

Tenant administrators in Claude for Government work with lists that describe who was refused and with controls that affect who gets in.

**Clearing a record only removes the record.** The **Rejected sign-ins** list on the Identity and access page holds people who tried to sign in and were turned away. **Clear** deletes a single record, and **Clear all** empties the list. Neither action blocks anyone. If the same person is refused on a later attempt, a fresh entry appears.

**A provisioning rule changes placement, within limits.** To place the people of a directory group synced over SCIM, the administrator adds a provisioning rule covering that group. Its reach goes beyond newcomers, since a member with an account in another organization can be moved by it. Primary Owners are the exception. Three kinds of people are also left waiting or unplaced:

- accounts that are in no organization, which the rule doesn't place;
- people on a domain that the tenant hasn't verified, who aren't placed either;
- people whose mapped seat tier is out of free seats, who wait for one.

**Deactivation has its own remedy.** A person who sees the **Account deactivated** page has a deactivated account or a deactivated directory entry. The administrator reactivates them. An administrator who can't do so contacts the Anthropic representative.